An access token and a Developer API key are passed separately to the Claude API client in the Anthropic C# SDK. A program that wants to supply a token itself, such as one obtained through Workload Identity Federation, can place it in the `ANTHROPIC_AUTH_TOKEN` environment variable or set the matching property on `AnthropicClient`. That property is named `AuthToken`, and the SDK gives it no default.